**A required tool call can turn out to be a wait**

Code that requires a tool call from Claude in an async tools conversation should be ready for the response to be a wait call. The wait tool, used for waiting on running calls, is one of the possible picks. On the Claude Messages API this combination is available only if both the chosen model and the thinking setting permit it. The feature being combined with async tools here is forced tool use.